**Making the smoke test check your own tools**

To have a CI run exercise a custom MCP tool on a Claude Code self-hosted runner image, write a prompt that asks Claude to run the tool and assert on the tool's output. The example end-to-end script ships with simpler checks: it tells Claude to say an exact string, `ok: custom tools are reachable` on the first turn and `ok: follow-up delivered` on the second, then looks for that sentinel in the reply. The prompts sit in `TURN1` and `TURN2` and the expected strings in `EXPECT1` and `EXPECT2`, all meant to be swapped out. Self-hosted environments are in public beta for Team and Enterprise plans.